Intermediate tool results can stay out of Claude's context window when the tools are called by a script. On the Claude API, Claude can write that script in Python, with several tool calls and logic that prepares inputs or processes results, then execute it in a sandboxed container. The final output reaches Claude after the code has finished running. Programmatic tool calling is the feature that works this way.